Receiving a custom tool call is not the same as being cleared to run it. In Claude Managed Agents (beta), an `agent.custom_tool_use` event gives a TypeScript client the tool's `event.name`, such as `run_tests`, and its `event.input`, but a separate field settles whether the client executes it. The other tool call events, `agent.tool_use` and `agent.mcp_tool_use`, carry that field too. With `"allow"`, a hand-written loop runs the custom tool and sends the result; with `"ask"`, it needs a decision first. The field is `evaluated_permission`.